Preserved thinking's prefix check is the Claude API test that confirms the conversation before a replayed `thinking` block is unchanged. Its input is the request in the form the client submitted it. Whatever the API adds or rewrites on its own side is therefore never treated as an edit to the conversation. That covers server-side compaction, context editing, thinking clearing, and text the API injects itself. None of these belongs in a report of edits that break replayed thinking.